Nothing prints, and nothing fails either. A hobbyist's Ruby genealogy tool asks Claude to turn census notes into a family story, and the streamed request completes, but the story never shows up. The code looks like this:

```ruby
stream = client.messages.stream(
  model: :"claude-opus-5-6",
  max_tokens: 64000,
  messages: [{ role: "user", content: "Turn these notes into a family story: born 1881, miller" }]
)

message = stream.accumulated_message
stream.text.each { |text| print(text) }  # yields nothing
```

When `stream.text` in the Anthropic Ruby SDK yields no output, one cause to check is whether the stream was already consumed. Here `stream.accumulated_message`, which waits for the end of the stream, ran first, and on a consumed stream `stream.text` has nothing to yield. Swapping the two lines gives the correct order:

```ruby
stream.text.each { |text| print(text) }
message = stream.accumulated_message
```